An onboarding script that sets up a group for each new department in Claude Enterprise supplies a name for every group, and that name must be 1–255 characters. Each group comes into being with no members and no roles attached. The Admin API request that does this is `POST /v1/organizations/rbac_groups`, sent with an Enterprise Admin API key that has `write:rbac_groups`. In the Python SDK, the method is `rbac_groups.create`:

```python
import anthropic

client = anthropic.Anthropic()

for department in ["Design", "Sales"]:
    group = client.beta.organization.rbac_groups.create(name=department)
    print(group.id, group.name)
```